A logistics company tracks agent-run shipment investigations in a table filled purely from notifications that Anthropic posts to its server. After an afternoon outage, several rows still say "running" days later. No error arrived, and nothing hinted that messages had gone missing.

Claude Managed Agents webhooks behave this way once retries run out. Each event gets up to three delivery attempts per endpoint. When the last one fails, the event is dropped. It isn't queued, and no signal reports the loss. Webhooks are not a durable log, so an application that must observe every transition should reconcile by listing or fetching the resource.

A periodic job in the Python SDK can refresh the unfinished rows:

```python
for session_id in unfinished_session_ids():  # from the company's table
    session = client.beta.sessions.retrieve(session_id)
    save_state(session)  # application code
```

Webhooks then provide quick updates, and the job repairs gaps.